Anthropic's brief-section-drafter skill, in the claude-for-legal repository, directs Claude to match house style on four points. Citation format (Bluebook, ALWD or local) is matched exactly, with signals, pincites and parentheticals following house practice and confirmed against the local rule. Structure follows how the firm organizes arguments, such as CRAC, topic sentences first, or headings that argue versus headings that describe. Tone is aggressive or measured, matching the seed brief. Length follows the local rule or standing order.